A growing prompt is one of the cost factors of Resumable Messages, the beta feature that resumes paused turns on the Claude API. Earlier output from the turn lengthens the prompt of a resuming request, which can have two effects. On some models, it can trigger long context pricing. It can also leave the most recent cache write outside the lookback window of prompt caching, and the result is another cache write.